**Can I rely on Opus to ask follow-up questions?**

*My flight lookup tool requires a date. A colleague claims Claude Opus always asks when the user leaves it out, so we need no fallback. True?*

"Always" overstates it. When a user's prompt lacks the information to fill a required tool parameter, Claude Opus is much more likely to recognize the gap and ask for the value, whereas Claude Sonnet might ask or might infer something reasonable. That tendency describes the Claude Opus family rather than one version, and it isn't a guarantee, especially with more ambiguous prompts and less capable models. For your Claude API flight tool, a clarifying question about the date is the likelier outcome on Opus, not a certain one.